Subagent cost on the Claude API has two drivers. A subagent is a separate request that handles one independent subtask, and each one reads its own context. In addition, requests sent at the same moment do not share a prompt cache. Running subtasks concurrently can therefore shorten a task while raising its price. A cost limit applies to the whole configuration, meaning the main agent and all of its subagents counted together.